**Q: So I had Claude read my slide deck PDF and write out a page-by-page narration. Nice! What can I actually do with it, and is it basically a perfect copy of the deck?**

You can now use the deck in any text-only workflow, including vector search. That helps with RAG, where multimodal PDFs can cause problems in embeddings. You can also paste the narration into a plain text prompt and ask Claude questions without attaching the PDF.

It isn't a perfect copy. The Claude Cookbook describes the narration in its own example as "far from perfect but it's pretty good." As a sanity check, the Cookbook asks Claude a few questions using only the narration.